**An exception while listing tools**

Fatima runs the MCP server behind a logistics company's Claude connector. It builds its tool list from an internal service. When that service went down, the raw exception message, address included, showed up in her logs.

Servers that support Claude file transfers, through the experimental File Uploads and Downloads extension (expect breaking changes), must handle failures in the handler for `tools/list` themselves. That handler is `listTools` in TypeScript and `list_tools` in Python. Fatima catches the exception and throws error `-32603` with a message of her own. In Python she adds `from None`:

```python
from mcp.shared.exceptions import MCPError

try:
    ...  # build the tools/list result
except Exception:
    raise MCPError(-32603, "The tool list isn't available right now.") from None
```

Without this step, an exception's text, with any URL in it, can reach Claude or the server's logs.